Segments and communications each have their own tools when Claude works with HubSpot data. On the communication side there are three: `search_communications`, `search_conversations` and `get_conversation_channel_metadata`. The segment side has a pair, `query_segments` (plural) and `manage_segment` (singular). These five tools are part of the HubSpot integration for Claude, listed at claude.com/marketplace/plugins/hubspot.